A message graded at risk level 0 is not meant to come with a written reason in Anthropic's risk-level moderation example for the Claude API. The format sent to Claude, which must be returned alone and free of markdown or code fences, is:

```text
{
  "risk_level": <Numerical field denoting the risk level>,
  "categories": [Comma-separated list of violated categories],
  "explanation": <Optional. Only include if risk level is greater than 0>
}
```

After parsing, the Python code indexes `assessment["risk_level"]` and `assessment["categories"]` directly, while the field that may be missing is fetched with `assessment.get("explanation")`.